**Three products, three `tools` arrays: case studies on the Claude API**

Three teams use Claude 4.6 or later models with server-side tools, which Anthropic runs on its own infrastructure. Their needs lead to different declarations.

**A news helper.** Its task is to search the web for recent events, so the team declares web search:

```json
{ "type": "web_search_20260318", "name": "web_search" }
```

Although the request has no code execution entry, the parser accepts `code_execution_tool_result` blocks. This block of code execution output is possible whenever another tool lists code execution in its `allowed_callers`, and web search does so by default from `web_search_20260209` onward.

**An article summarizer.** Its task is to retrieve the content of a page, which is the job of web fetch:

```json
{ "type": "web_fetch_20260318", "name": "web_fetch" }
```

**A market charting tool.** It must find sources, retrieve their pages and then plot figures. Search and fetch can share a request, so both are listed. Plotting is visualization for the application's own purposes, which calls for code execution as a third entry:

```json
{
  "tools": [
    { "type": "web_search_20260318", "name": "web_search" },
    { "type": "web_fetch_20260318", "name": "web_fetch" },
    { "type": "code_execution_20260120", "name": "code_execution" }
  ]
}
```

The version of that third entry matters. Next to web tools dated `_20260209` or later, it should be `code_execution_20260120` or later, because the API rejects older code execution versions alongside them. The same rule covers data analysis and file processing.